**Where a shared default is configured**

A finance lead wants everyone in one group to get the same default spending cap. That change is made in claude.ai Organization settings, the place where a Claude Enterprise organization configures its group, seat-tier and organization-level defaults. None of these three can be written programmatically through the Spend Limits API. What that API does write is the per-user override, a cap attached to one named member, such as an exception for a single analyst who needs more than the group's default allows.